Most customers of a guitar-tab library are individual musicians, not companies. Its developer worries that logging in with a Claude account will work only for people who belong to a Claude organization, which would shut many players out.

Sign in with Claude, a beta feature, does not demand that for a basic sign-in. When the request asks only for the account identifier, the email address and the name, the user doesn't need a Claude organization.

There is one exception: an app that is limited to the developer's own organization. The allowance doesn't apply in that case. For the tab library, the developer keeps the request to those three details and does not limit the app to her organization, so a guitarist without a Claude organization can sign in.